**Describing an OIDC identity provider to Claude Desktop**

Since the v2.7032.0 release of 2026-09-22, an administrator can describe an OpenID Connect identity provider to Claude Desktop in one object. It shipped with the string fields `clientId`, `issuer`, `authorizationUrl`, `tokenUrl`, `scopes`, `resource` and `additionalRedirectReferrerHosts`, the boolean `appendOfflineAccess`, the integer `redirectPort`, `bearerTokenType` (`id_token` or `access_token`) and `redirectHost` (`127.0.0.1` or `localhost`). That object is `inference.credential.oidc` in JSON and `inferenceIdpOidc` as an MDM (device management) key. Choosing between a `browser` and a `broker` sign-in is a separate setting, `inference.credential.authFlow`, whose MDM key is `inferenceIdpAuthFlow`.

```json
{
  "inference": {
    "credential": {
      "authFlow": "broker",
      "oidc": {
        "clientId": "<string>",
        "issuer": "<string>",
        "bearerTokenType": "access_token"
      }
    }
  }
}
```